**Q: We upload one file per chat with the Claude Files API. Each file is private to that conversation, right? And only the API key that uploaded it can use it?**

Both assumptions are wrong. Files uploaded with the Claude Files API are scoped to the workspace. They are not tied to an end user, a conversation or a session.

Any API key with access to a workspace can access any file uploaded to that workspace, whichever key did the upload. If two services use keys for the same workspace, each can reference the other's files by `file_id`.

The workspace is the isolation boundary for files. Your application has to track which user or chat owns which file, and files that must stay separate belong in separate workspaces.